**Q: Is `anthropic-version` mandatory when reading a telemetry destination? Which value?**

**A:** It is optional on this call. The Claude API's Retrieve a Telemetry Destination endpoint, which reads one OpenTelemetry export destination by ID, accepts `anthropic-version` as an optional string header. Anthropic's reference examples for this endpoint do send it, with the value `2026-10-21`, and they use that same value on the Claude API, on Claude Platform on AWS, and on Google Cloud (Anthropic managed). A request that includes the header looks like this:

```bash
curl https://api.anthropic.com/v1/organizations/telemetry_destinations/$DESTINATION_ID \
    -H 'anthropic-version: 2026-10-21' \
    -H "Authorization: Bearer $ANTHROPIC_API_KEY"
```